Stopping the containers that connect a newsroom's story archive to claude.ai can take a while, and an impatient developer wants to shorten how long Docker waits before ending them.

Those waits are tied to other settings. In the reference Docker Compose file for a Claude Enterprise MCP tunnel, each long-running service has a `stop_grace_period` that is longer than a timeout in its own config file:

| Service | `stop_grace_period` | Longer than |
| --- | --- | --- |
| `mcp-proxy` | `35s` | `shutdown_timeout` in the proxy config (`30s` in the reference) |
| `tunnel-client` | `70s` | `drain_timeout` in the client config (`60s` in the reference) |

If he adjusts either number in a pair, the grace period should stay the longer of the two. Both services also set `restart: unless-stopped`, so he needs no extra restart policy for them.